Handling customer data under HIPAA, SOC 2, GDPR, PCI-DSS and CCPA means Deepgram requires licenses on which training is off by default and not changeable by users. That requirement applies to Claude Enterprise, to which Deepgram moved the entire company in a hard cutover in mid-2026. Retention, tool permissions and organization-scoped Model Context Protocol (MCP) allowlists are managed centrally, sign-in uses SSO, and new hires have accounts issued automatically ahead of their first day.